**I never asked Claude Sonnet 5.5 to think, yet it thinks before answering. How do I skip that step?**

That is the default behavior. Claude Sonnet 5.5 has adaptive thinking, where the model decides how much to think, turned on unless you change it. To turn off the up-front thinking, send the lowest setting:

```
thinking: {type: "between_tools"}
```

One condition applies: use it at `high` effort or below. Effort is the parameter that controls thinking depth, latency and cost, and `high` happens to be its default for this model on the Claude API. Don't reach for the `"disabled"` type, however natural it looks. Claude Sonnet 5.5 answers that type with a 400 error.